**Where a bearer token should sit inside a pod**

A JWT-SVID, the signed token that SPIRE issues to a workload for Claude API federation, is a bearer credential, so a pod should hold it somewhere other than the node's disk. The spiffe-helper sidecar, which has the host's SPIRE Agent socket mounted into it, fetches the token and writes it to a volume. The application container sees the same volume, and both use the mount path `/var/run/secrets/anthropic.com`. To keep the file in memory, define that volume as an `emptyDir` with `medium: Memory`.